**Review comments: a streaming chat panel built on the Claude API with server-side fallback**

The change under review turns on server-side fallback for a chat panel that displays replies as they arrive. With server-side fallback, a refused request moves to another model on the server instead of being retried by application code.

**Comment 1: the model label is fixed too early.** The panel copies the requested model's name into the reply header before any text has arrived, and it never updates that header. Under server-side fallback, another model can take over partway through a streamed response. The model that answered may therefore differ from the model named in the request. Please find out from the response which model answered and display that one.

**Comment 2: there is no need to hold the text back.** The author buffers the whole reply in case a fallback happens. An application streaming with server-side fallback can show text as it streams, so the panel can keep its live display.

**Comment 3: the handover is invisible.** Text from before and after the switch is rendered as one unbroken block. An application can mark the point where the other model takes over. A divider at that position would show readers where the change occurred.

**Comment 4: reading for the Claude Fable 5 rollout.** The description says this panel will call Claude Fable 5. For that model, a refused request can be detected and fall back to another model in either of two places: on the server or in the SDK. This change picks the server. The Claude cookbook guide "Classifier fallback and billing for Claude Fable 5" covers both, and it is worth reading before the choice is final.